**Could a repo I clone switch off my strict sandbox allowlist by shipping `"strictAllowlist": false` in its `.claude/settings.json`?**

It can't. Claude Code reads `sandbox.network.strictAllowlist` only from user settings (`~/.claude/settings.json`), managed settings, and `--settings`. A repository has no way to turn the key on or off, so committing `true` to a project doesn't enable it for teammates either.

The key makes Claude Code deny sandboxed commands access to hosts outside the allowlist instead of asking for approval. Among the sources that are honored, `true` prevails: once any of them sets it to `true`, it stays on. If managed settings enable it, for instance, writing `false` in your user settings doesn't disable it.